# Code Review: A Claude Code Settings Edit That Drops a Hook

**Context.** A developer's `~/.claude/settings.json` already defined one Claude Code hook, a shell command that runs automatically on a lifecycle event. It ran Prettier after edits. The developer wanted a macOS notification as well and pasted this block over the existing `hooks` object:

```json
{
  "hooks": {
    "Notification": [
      {
        "matcher": "",
        "hooks": [{ "type": "command", "command": "osascript -e 'display notification \"Claude Code needs your attention\" with title \"Claude Code\"'" }]
      }
    ]
  }
}
```

**Finding.** Adding a `hooks` block to a settings file is the right way to create a hook, and this snippet would be correct in a file that had none. Here it replaced the whole object, so the `PostToolUse` formatter is gone. A settings file has a single `hooks` object, and a new event belongs inside it as a sibling of the event keys already present.

**Corrected version.**

```json
{
  "hooks": {
    "PostToolUse": [
      {
        "matcher": "Edit|Write",
        "hooks": [{ "type": "command", "command": "f=$(jq -r '.tool_input.file_path') && npx prettier --write --ignore-unknown \"$f\"" }]
      }
    ],
    "Notification": [
      {
        "matcher": "",
        "hooks": [{ "type": "command", "command": "osascript -e 'display notification \"Claude Code needs your attention\" with title \"Claude Code\"'" }]
      }
    ]
  }
}
```

The restored entry uses the matcher `Edit|Write`, reads `.tool_input.file_path` with `jq`, and runs `npx prettier --write --ignore-unknown` on that file.

**Verification.** Type `/hooks` at the Claude Code prompt to open the hooks browser, check that the new hook is listed under `Notification`, and press `Esc` to return to the CLI.

**Reviewer's note.** Hand-editing is optional. The developer could have described the notification in the Claude Code CLI and had Claude write the hook.